An office manager at an architecture studio keeps a list of the add-ons that staff use with Claude. A designer has asked for one that lets an agent ring his mobile, and before noting it down, the manager wants to know who built it and whether anyone has confirmed who that developer is.

The plugin in question is CallMeMCP Phone, and its Claude marketplace listing answers both points. It is made by Serdar Oztetik, and its developer tier is Verified. The marketplace explains the label this way: "Verified plugins come from developers whose identity Anthropic has verified." The tier is therefore a statement about the developer's identity. The manager can record the name Serdar Oztetik, the Verified tier, and callmemcp.com as the site the plugin connects to.